Dmitri's prototype works from curl, and he is about to connect it to his band's group chat. His prototype is a Claude Code channel, an MCP server that pushes messages into a Claude Code session, and it gates inbound POSTs on a header:

```ts
const allowed = new Set(['dev'])

const sender = req.headers.get('X-Sender') ?? ''
if (!allowed.has(sender)) return new Response('forbidden', { status: 403 })
```

Only requests with `X-Sender: dev` pass; every other sender receives a 403. That arrangement is meant for local testing only, so he has two changes to make. A real bridge checks the chat platform's user ID against the allowlist, and it POSTs outbound messages to the platform rather than writing to an SSE stream. The gate matters more with permission relay, where anyone who can reply can approve or deny tool use. Channels are in research preview; Team and Enterprise organizations must explicitly enable them.